Before three months of leave, the founder of an architecture practice plans her handover. She is the Primary Owner of the firm's Claude Enterprise organization and wonders whether her office manager can be given everything she can do through a restricted role.

Not everything. Owner access, a beta setting that Anthropic announced for Claude Enterprise on October 20, 2026, gives a custom role an Owner's admin permissions, but it doesn't cover what only the Primary Owner can do. Those actions remain outside the office manager's reach even with the setting on.

For Owner-level administration, the founder can turn on Owner access on the role's Permissions tab in Organization settings > Roles. If the office manager is in one of the role's groups and his role is set to Custom, he gets full admin access, and the role still governs his models, connectors, and features.